`performance.now()` and `time.monotonic()` are the clocks in a timing hook for a beta browser toolset driver, in Anthropic's TypeScript and Python SDKs respectively. The TypeScript method is `protected override async execute(ctx, name, input)`. It logs the call ID, the member (browser operation) name, and the milliseconds elapsed, using your own `log`:

```typescript
const started = performance.now();
const result = await super.execute(ctx, name, input);
log.info(`${ctx.toolUse?.id ?? "-"} ${name} ${Math.round(performance.now() - started)}ms`);
return result;
```

Python defines `def execute(self, context, name, input)` and gets the ID from `context.tool_use.id if context.tool_use else "-"`. Either override makes all members count as implemented, so disable unserved ones in `configs`.